**Zoom token call returns HTML or a 404**

When a request for a Zoom OAuth token comes back as HTML or with a 404, the thing to inspect is the endpoint that the request went to. A developer should confirm the call is not going to `/oauth/token` and compare it with the complete token exchange URL, `https://zoom.us/oauth/token`. Wrong endpoints are common enough to be listed as a high-frequency mistake in the file this advice comes from: the OAuth `common-errors.md` page of the partner-built Zoom plugin for Claude, found in the `anthropics/knowledge-work-plugins` repository on GitHub.